**Continue with Claude for people who are already connected**

The beta **Continue with Claude** dialog box isn't repeated for someone who has your connector in Claude and has completed sign-in to your product. That person sees it again only by removing the connector and adding it once more. Claude also skips the dialog box while the connector's button reads **Reconnect** or **Re-authorize**, which can be the case after a failed connection, for example.